`ANTHROPIC_AUTH_TOKEN` is second in the order that the Anthropic C# v13 client, the Go v2 client and Java v3's `fromEnv()` follow when code passes no Claude API credential. The first match wins:

1. `ANTHROPIC_API_KEY`
2. `ANTHROPIC_AUTH_TOKEN`
3. `ANTHROPIC_PROFILE`
4. The workload identity federation variables
5. The active profile on disk

The Go SDK used this same order in v1.